**Q: Got any curl one-liners for checking a Zoom UI Toolkit deployment from the terminal?**

Two come with the UI Toolkit preflight runbook in the partner-built Zoom plugin (anthropics/knowledge-work-plugins), under "Copy/Paste Validation Commands." Both use the `UI_TOOLKIT_BASE_URL` variable for your app's base URL.

```bash
# 1) Verify token endpoint responds with JSON
curl -sS -i "$UI_TOOLKIT_BASE_URL/api/token"

# 2) Verify app route is reachable
curl -sS -i "$UI_TOOLKIT_BASE_URL"
```

The first command should return valid JSON from the token endpoint. The second should return valid HTML for the app route. If the API answers with HTML instead of JSON, the runbook says to re-check the route mapping or proxy.